**Worked example: from query groups to an audited statement**

Consider a hypothetical editor at a gardening site who has added AEO & AI Overview Optimizer from the Claude plugin marketplace. The plugin comes from Automations.app and holds 16 Agent Skills for AEO and Google AI Overviews, which its listing calls evidence-based. The editor uses three of them.

**Step 1: Decide what to work on.** The editor supplies Search Console Insights generative AI query groups and impression-share buckets to `aio-insights-query-opportunity`. This skill combines them with business relevance to prioritize editorial opportunities, and it does so without inventing exact search volumes. Suppose that a group of queries about pruning roses comes out as the priority.

**Step 2: Rewrite one part of a page.** The editor pastes in the part of the site's rose guide that deals with pruning and turns to `aio-answer-first-rewrite`. This skill works on a limited, supplied page section. Its aim is that readers can understand four things: the direct answer, the evidence, the exceptions and the next steps. The rewrite is not supposed to sacrifice nuance, and it makes no AI-only ranking promises.

**Step 3: Check a captured statement.** The editor has saved an AI Overview statement about rose pruning along with its links. `aio-attribution-verification` audits whether the linked evidence really supports that statement, and it accepts a captured AI Mode statement as well. The audit preserves the difference between a citation, a mention, an omission and an inaccurate attribution, so the editor does not treat these as one outcome.